Reordering your custom spinner tips in Claude Code wipes the show history of any tip written as a bare string. Claude Code identifies such a tip by where it sits in the list and gives it the default cooldown and priority of `0`. To make history and cooldown survive edits, turn the string into an object with its own `id`, such as `{ "id": "review", "text": "Run /review before opening a PR" }`, inside the `tips` array of `spinnerTipsOverride`. That form needs v2.1.247 or later and must live in user, `--settings` or managed settings.